**Trying your integration when every request needs a paying profile**

An organization that Anthropic requires to charge all model requests to linked customers still needs something to bill during development. It can use a user profile, the record that normally represents a customer, linked to the same organization that owns the app. This Linked billing allowance (beta, Claude Platform OAuth) lasts only as long as the app's status is **Testing**. Your Anthropic account team, where one exists, or Anthropic support can answer questions about the restriction, known as being *limited to billing customers*.